Google Cloud Storage write failures for Sealed Safety Data (prompts, responses, and model reasoning encrypted in Anthropic's format) are retried under the Enterprise Frontier Safeguards beta. You can lose the data unless you restore the bucket within about 46 hours of the request and keep each workspace on it. By about 72 hours after the request, Anthropic stops retrying and then deletes the data. It can't be recovered by anyone, and it isn't sent to Anthropic-managed storage. Tell your Anthropic account team as soon as you notice a failure.